His Redshift query has finished, and a game studio's dashboard developer wants the actual rows in his app. The Amazon Redshift Data API returns them through `GetStatementResult`, covered in the redshift plugin of Anthropic's claude-tag-plugins repository. The request takes the statement's `Id` and, for paging, a `NextToken`. The response holds `ColumnMetadata`, `Records`, `TotalNumRows` and `NextToken`:

```json
{
  "ColumnMetadata": [{"name": "id", "typeName": "int8", "nullable": 0, ...}],
  "Records": [
    [{"longValue": 42}, {"stringValue": "foo"}, {"isNull": true}]
  ],
  "TotalNumRows": 1234,
  "NextToken": "..."
}
```

Each record is an array of typed fields, so his parser has to unwrap every value: `longValue` holds 42 here, `stringValue` holds "foo", and `{"isNull": true}` marks a null. To get the next page, he sends `{"Id": "...", "NextToken": "..."}` with the token from the previous response.